**Leftover subagent worktrees in an untrusted repository**

Old subagent worktrees that are not cleaned up after Claude Code runs can trace back to the repository not being trusted. Trusting it restores cleanup, provided it is your own. The behavior belongs to `-p` sessions and dates from version 2.1.359 of January 5, 2027. It applies when such a session either uses `cd` to enter the untrusted repository or opens it with neither `project` nor `local` listed in `--setting-sources`.